# Troubleshooting the Anthropic Terraform provider

**`terraform init` fails while searching for `hashicorp/anthropic`.**
One of your modules uses the provider's resources or data sources without saying where the provider comes from. Put `source = "anthropics/anthropic"` in that module's own `required_providers` block. Check every such module, including child modules.

**The plan stops with `Unable to Move Resource State`.**
A `moved` block, which normally records a change of address, is trying to change a resource's type, and it can't. For a workspace going from `anthropic_workspace` to `anthropic_beta_workspace`, use the procedure on the `anthropic_beta_workspace` reference page in the Terraform Registry.

**An agent's deployments were archived, yet the plan never listed it.**
The agent was destroyed or replaced. Either action archives every deployment of that agent, permanently, and the plan gives no sign of it. Repointing the deployments at a new agent in the same apply doesn't save them, because Terraform's default order destroys the old agent first.

**URLs are `null` after `terraform plan -generate-config-out=generated.tf`.**
This is expected during an import. URLs count as sensitive, so the generated configuration doesn't fill them. Enter them by hand in `generated.tf`: in `mcp_servers` for each agent, and in `mcp_server_url` and `token_endpoint` for vault credentials.

**An imported `anthropic_beta_telemetry_destination` shows no `headers_wo`.**
Nothing was lost. The destination retains the request headers that it sends to your observability platform, such as that platform's API key. The argument is absent because header values never come back from the API. To put the headers under Terraform's control, supply `headers_wo` and a new `headers_wo_version`, both in the same apply.